**Guarding against an empty date format**

Passing an empty format string to a date tool is an error that Claude seldom makes, according to Claude Academy's course on Claude with Google Cloud's Vertex AI. The example Python tool function guards against it anyway, since a message like "date_format cannot be empty" tells Claude both the problem and the fix:

```python
    if not date_format:
        raise ValueError("date_format cannot be empty")
    return datetime.now().strftime(date_format)
```

The line that stops the empty string from reaching `strftime` is the `if not date_format:` check inside `get_current_datetime`.